A string returned in one tool result and sent back in a later tool argument is all that the Model Context Protocol (MCP) sees when a server names its state for a model. The protocol treats that string like any other tool data. A developer searching for a `handles/*` method, a handle type in the schema, or a wire-level handle concept will find none of them. SEP-2567, created on 2026-03-11, calls these strings explicit state handles and states that using them is not a protocol change.